A developer writing a Python wrapper for a garden-design tool wants a single `mode` argument with the choices low, medium, high and adaptive, all forwarded to one Claude API field.

Those four words belong to two controls. The `thinking` parameter decides whether Claude reasons in thinking blocks before answering. The `effort` parameter, sent as `output_config.effort`, decides how much work goes into the whole response. `adaptive` is a thinking mode in which Claude determines when and how much to think, and it should not be passed as an effort level.

On Claude Sonnet 5.5, adaptive thinking is already the default, so the wrapper only needs a real level:

```python
import anthropic

client = anthropic.Anthropic()
response = client.messages.create(
    model="claude-sonnet-5-5",
    max_tokens=4096,
    messages=[{"role": "user", "content": "Plan a shade border for clay soil."}],
    output_config={"effort": "medium"},
)
```

In adaptive mode, that level also influences how often and how deeply Claude thinks.